An organization can see how its OpenTelemetry destination answers without altering the destination's configuration, `state` or `delivery_health`, even when the destination is disabled. The Claude API does this by making a single attempt, never retried, to deliver a span called `anthropic.test` using the destination's registered headers, then reporting the answer. The beta Organization call is `POST /v1/organizations/telemetry_destinations/{destination_id}/test`, named Test a Telemetry Destination.